**I turned on `clear_tool_uses_20250919` with a 30,000-token trigger and `keep` at 4. My agent read four huge files, blew far past 30K, and nothing got cleared. Is this a bug?**

No. In the Claude API, this beta context edit (enabled with `context-management-2025-06-27`) needs two conditions before it fires. The context must be past `trigger`, and there must be more than `keep` tool uses on record. With `keep` set to 4 and only four tool uses so far, every result is still among the most recent ones, so nothing qualifies for removal.

Once later calls push the count above four, clearing fires server-side. Tool results older than the most recent `keep` are swapped for placeholders and the context size drops.